A crossword-clue generator written in Java sleeps for a fixed two seconds and tries again whenever the Claude API answers 429 Too Many Requests. Its author picked the number by guessing and wonders what the pause ought to be.

The Anthropic Java SDK chooses the pause for its own automatic retries, which cover 429 responses among other failures. It first looks at the `retry-after` response header and, if that header is present, waits as long as it specifies. Otherwise it falls back to a short exponential backoff, meaning the delay grows from one attempt to the next.

The fixed sleep can be removed, since the SDK makes up to two retries by default. Should the request still fail, the developer can catch `AnthropicServiceException` and read the header as a list of values:

```java
e.headers().values("retry-after")
```